**Q: Who in our company has to sign off before we can start with EFS, and in what order do things happen?**

An Organization Admin signs off, but only after Anthropic has confirmed eligibility. For Enterprise Frontier Safeguards (EFS), which is in beta, the order is:

1. Check the Programs page in the Claude Console. If **Enterprise Frontier Safeguards** isn't listed, apply for it.
2. Wait for Anthropic to confirm that your organization is eligible. The Organization Admin then accepts the terms on that same Programs page.
3. Work through the EFS setup guide written for your platform.

Two platforms take a different route. For Claude Models on Google Cloud (Google managed), your Anthropic account team provides access. For Amazon Bedrock, access comes from AWS.